**In commerce-agents, each agent has a separate directory for every way of running it, right?**

Yes. In the anthropics/commerce-agents repository, the shopping role and the merchant role each have one directory per path:

- `runtime-messages-api/` is the Messages API path, home to `ShoppingAgent`, `MerchantAgent` and the merchant analysis delegate.
- `runtime-agent-sdk/` is the Claude Agent SDK path, where each agent is expressed as `ClaudeAgentOptions` and comes with a console.
- `managed-agents/` is the Managed Agents path, holding the manifest directory (with the derived `system.md`) and the role's MCP server.

Each role also has a `skills/` folder. It contains five flows, and every flow has one `SKILL.md` file.